**My MCP tunnel stack is up. How do I get Claude to actually use the private servers behind it? Is it agents only?**

It isn't limited to agents. With the stack running, you can add a tunneled MCP server to an agent when you create a Claude Managed Agents session, and you can also call the same servers from the Messages API.

For the agent route, go to the Sessions page in the Claude Console (`platform.claude.com/sessions`). In the sidebar's workspace picker, select the workspace that holds the tunnel, since tunnels are workspace-scoped. Click **Create session**, create a new agent in the dialog box, and add the server under **MCP servers**. MCP tunnels on Claude Platform are in research preview, with access granted by request.